Rosa, a data engineer, starts a Claude Code task on her company's servers from the desktop app and later continues it from her phone. She wonders what lives where, since the phone shows the whole conversation.

Her company uses a Claude Code self-hosted environment, a public beta on Team and Enterprise plans that is off by default. Repository checkouts, build artifacts, secrets, and any files the session creates or modifies stay on the machines the company provisions. The conversation, meaning prompts, responses and tool results, goes to `api.anthropic.com`. Anthropic stores the session transcript, which lets Rosa resume the session from another supported surface.

An exception applies when sessions go through a self-hosted Agent Proxy, the credential-adding proxy that is in public beta and needs Claude Tag. In that case, what Anthropic receives can also include secrets that the sessions send.